**Worked example: how Gamma tested and adopted Claude 3 Haiku**

Gamma, an AI-powered presentation platform, replaced part of its language model setup through a short sequence of steps described in Anthropic's customer story.

**Step 1: choose a candidate.** Viral growth had made cost a concern for Gamma. The team was initially drawn to Claude for two reasons, its state-of-the-art performance and its cost-effective price point.

**Step 2: set up a fair comparison.** Gamma chose an A/B test, which compares two versions of a product by their results. One side was the company's existing solution, and the other was Claude 3 Haiku.

**Step 3: implement.** The work was small. In co-founder Jon Noronha's words, "Implementing Claude took a couple days and about ten lines of code."

**Step 4: read the feedback.** In the test, positive feedback for advanced use cases, the category that includes turning a long document into a presentation, increased 30%.

**Step 5: ship.** On the strength of that outcome, Gamma quickly released the new version of its app to production.

**Step 6: follow the effect into the business.** Noronha tied satisfaction to revenue behavior: "Claude has driven 30% improvement in user satisfaction, which has translated into a 20% improvement in our free-to-pay conversion rate." That rate measures how many free users move to paid.